**Collecting the final output of an MCP task after providing input**

Supplying input to a Task through `tasks/input_response` brings back only an acknowledgment, not the tool's output. The MCP (Model Context Protocol) client goes on polling `tasks/get` until it sees the status `completed`, and then it fetches the final content, which for the echo tool in SEP-2322 is the text "Echo: Hello World!". That fetch uses the same method that earlier delivered the input requests: `tasks/result`. SEP-2322 is the Multi Round-Trip Requests proposal from 2026-02-03, and it reflects the design as accepted, so later revisions should be taken from the current specification.